After the recommended commit of a `/claude-api build-eval` eval, `report.html` is gitignored, so a fresh clone lacks it. By default the clone lacks the builder too, because that script comes with the claude-api skill. Getting the report back takes two moves: run any `/claude-api` command so that `shared/evals/report/build-report-lite.mjs` is extracted, then run it on the flow's directory. Here `<base directory>` is the "Base directory for this skill" shown when the skill loaded.

```bash
node "<base directory>/shared/evals/report/build-report-lite.mjs" .claude/hillclimb/<flow>/
```